Rules in robots.txt can disallow the crawling of media files on a website, and Anthropic lists this as a way to block images and video from Claude web search. The method works because Anthropic's search partners only index images and videos that their bots are allowed to crawl. Blocking the files with robots.txt rules prevents those partners from accessing them. This option is applicable to images and video, unlike the `noindex` tag or password protection, which apply to all content types.